Cases with n≤3 may be degenerate, so a solver hunting for a pattern in small cases should keep testing beyond the first nontrivial one. Within that limit, hand-solving n=3, n=4 and n=5 is worthwhile for a stuck solver, because the pattern those cases reveal often turns out to be the proof. This is how the solver heuristics of the math-olympiad plugin, in Anthropic's claude-plugins-official repository, present Pólya's move called "specialize".